A senior analyst has to defend a forecast to a skeptical investment committee. The members will ask why each product line and each region grows as the spreadsheet says, and "we expect solid demand" will not satisfy them.

The Projection Assumptions section answers this need. The initiating-coverage skill, in the equity-research plugin of Anthropic's financial-services repository, marks it in Task 5 (Report Assembly) as critical new writing: 2,000-3,000 words of specific, quantified assumptions. Claude is told to read two tabs of the financial model with the XLSX skill, the Scenarios tab to inform the assumptions and the Revenue Model tab for product and geography projections. It then writes 8-12 points per major product and 6-8 points per major region. The section also includes margin, opex (operating expenses), capex (capital expenditure) and working capital assumptions.